**If I run Claude Code in `bypassPermissions` mode, all my permission rules get ignored, don't they? I want `.env` to stay off limits.**

`deny` rules still apply. They hold in every permission mode, auto and `bypassPermissions` included, which makes them the right home for a ban on reading `.env`. Permission rules control what Claude may run, read and fetch, and you can set them in `.claude/settings.json`:

```json
{
  "permissions": {
    "allow": ["Bash(pnpm tsc --noEmit)"],
    "ask": ["Bash(git push *)"],
    "deny": ["Read(./.env)", "Read(./.env.local)", "Read(./secrets/**)"]
  }
}
```

Confirm it by asking Claude to open `.env` with the `Read` tool; Claude Code blocks the call. Rules match tool calls, so a script that opens the file isn't covered.